**Q: With keyless Foundry auth in the Claude Office add-in, what happens to the token over its lifetime? Will people be prompted constantly?**

Most of it is silent. With keyless sign-in on Foundry direct, Claude for Microsoft 365 acquires the user's Microsoft Entra ID token through Nested App Authentication inside Office. It sends the token to `<resource>.services.ai.azure.com`, where `<resource>` is your Microsoft Foundry resource name, as `Authorization: Bearer`. The add-in renews the token silently before it expires, and if Azure rejects a token early, it re-authenticates once. A user sees a Microsoft sign-in prompt if silent sign-in is not available. On a first sign-in, the add-in then connects automatically.